A registration of creative work only means something when a human stands behind it, in the view of spArxx.io, and the company provisions its service accordingly. An AI gains the use of the timestamping tools once the spArxx.io connector from the Claude marketplace is connected, yet the account behind that connection must still be provisioned by a person. The company describes this requirement as intentional.